**Q: Why does Claude say "Claude doesn't respond in channels that include guests." when this is a Slack group DM and not a channel?**

The wording says "channels", but Claude Tag also gives this reply in a group DM, which is a Slack direct message among several people. Two things are true when you see it: the group DM includes a Slack guest, and your admin's guest setting keeps Claude from replying.

You can address either one. Start a group DM without the guest, adding Claude as one of the people, and mention `@Claude` with your request there. If the guest needs to be part of the conversation, ask your admin about the guest setting.